**Decision guide: matching a request to a component of the Oak National Academy plugin**

Oak National Academy's plugin can be added to Claude from the Claude marketplace on claude.com. It provides Oak teaching resources that are free and aligned to the national curriculum. The four situations below each point to one of its components, following the plugin's own descriptions.

**You have a draft plan and want it audited, sanity-checked or sequence-checked.** The fit is `audit-sequence`. It compares the plan with Oak's thread-graph of coherently sequenced units and with the prior knowledge statements recorded by each unit.

**You want to know what pupils get wrong in a topic.** Choose `find-misconceptions`, which brings up the misconceptions that Oak has documented for that topic. Every one comes with the point in the teaching sequence where it surfaces and a concrete response for the teacher.

**You are creating or reviewing a curriculum, unit, lesson or resource and want Oak's principles tied to real data.** The component for this is `oak-curriculum-principles-mcp-enabled`. Through the Oak Curriculum MCP server, it grounds Oak National Academy's six curriculum principles in Oak's live curriculum data.

**You are making or reviewing a document, slide deck or other artefact and it needs to be accessible.** Turn to `oak-accessibility`. It makes any artefact meet the accessibility standard WCAG 2.2 AA, and it audits artefacts that already exist against that standard. Oak branding is not a condition: the component treats WCAG 2.2 AA as the accessibility floor for everything, Oak-branded or not.